An engineer preparing an environment for Anthropic's pitch-agent plugin wants to know how Claude gets to look at the slides it has filled in, since the checks are visual. The pitch-deck skill in the anthropics/financial-services repository converts the deck to images in Phase 4, using two commands:

```bash
# Convert to images for visual validation
soffice --headless --convert-to pdf presentation.pptx
pdftoppm -jpeg -r 150 presentation.pdf slide
```

The first command turns `presentation.pptx` into a PDF, and the second turns `presentation.pdf` into JPEG slide images. Claude then checks each slide image against the skill's validation checklist, looking for problems such as unreadable text or content beyond slide boundaries. The skill cautions that LibreOffice, which it uses for this validation, does not render PowerPoint files accurately, so the finished file still needs a review in Microsoft PowerPoint before distribution.